One person may want Claude to challenge their thinking and keep replies concise, while another wants a supportive partner who answers in detail. A third choice is whether Claude should concentrate on ideas or on analysis. Stating these preferences tells Claude what kind of collaborator to be. The AI Fluency Framework, taught in the Claude Academy course "AI Fluency: Framework Foundations," names this Performance Description.